**Go SDK, `computer_20250124`. Standard client or something else? And where are the parameters written up?**

Use the beta namespace rather than the standard client, and put `computer-use-2025-01-24` in `Betas`. The same approach applies to the other earlier version of Claude's computer use tool, `computer_20251124`, whose value is `computer-use-2025-11-24`. Both versions are in beta and need the value on every request.

The option's spelling depends on the SDK language. The general name is `betas`; Go and C# capitalize it as `Betas`, Java uses `.addBeta()`, and Rust uses `.add_beta()`. Parameters for both earlier versions are in the beta Messages API reference. Moving to `computer_toolset_20260801` reverses this setup: you remove the beta value and call through the standard client.